While writing the packaging script for a Windows webinar app, Adaeze wants an exact exclusion list: which bundled vendor files must her code-signing step leave alone?

The troubleshooting guide in the partner-built Zoom plugin, written for Zoom Windows Meeting SDK v6.7.2.26830, names eight protected files that must not be re-signed:

- `CptControl.exe`
- `CptHost.exe`
- `CptInstall.exe`
- `CptService.exe`
- `CptShare.dll`
- `zzhost.dll`
- `zzplugin.dll`
- `aomhost64.exe`

Five are executables and three are DLLs. Re-signing any of them, or adding a new signature, causes error code `105035` when the SDK runs. Adaeze should put all eight names in her script's skip list so that build and deployment pass over them.